**Q: I'm new to this. Once Claude has my Eddie AI project link, what sort of thing am I supposed to type?**

Plain-language requests work as the starting point. The listing for the Eddie AI plugin in the Claude marketplace offers three examples:

- "Find every answer about pricing."
- "Make a 90-second story that opens on the strongest line."
- "Cut a vertical version with captions."

The first example searches the footage for a topic, the second asks for a story with a set length and opening, and the third asks for a differently formatted version. After a request like these, the listing says, Claude reads the transcripts and checks the shots, and Eddie builds the edit.